Checkpoint 1 in the canva-creator skill of Anthropic's small-business plugin is calendar approval. Claude is instructed to present the calendar table and wait for an explicit "looks good" before making a single Canva API call, such as `POST /autofills`. The skill's gotchas file calls this checkpoint the cheapest place to catch misalignment. Generating 10+ designs costs API calls, time and user attention, all of which are discarded if dates or channels are wrong or the owner changes a theme.